**Writing our Claude Platform setup checklist. Add a step to "activate web search"?**

*I assumed a tool that reaches the internet would be off until someone opts the organization in.*

It works the other way around, so you can skip that step. Web search is enabled for an organization unless an administrator has turned it off. Developers on the Messages API still add a `web_search` tool to the request's `tools`, but no organization-level opt-in comes first.

A more useful checklist item is a review of the Claude Console page at platform.claude.com/settings/capabilities. An administrator can disable web search there or restrict which domains it searches. After it is disabled, Messages API requests that include the tool fail with a 400 `invalid_request_error`.